**I've heard about Skills in Claude. Am I limited to whatever comes built in, or can I teach it my own process?**

You can teach it your own. Skills are instruction packages that teach Claude specialized workflows, and they include two kinds. Built-in Skills cover document creation. Custom Skills are ones that you create yourself.

If your team has a particular way of doing a recurring task, such as a set procedure for summarizing meeting notes, a custom Skill is the feature that fits: you package the instructions for that workflow, and the Skill teaches it to Claude. For document creation, the built-in Skills already exist, so you don't have to start by writing your own.